Saving a Claude Managed Agents (beta) agent fails with a 400 if its model is more capable than the advisor it consults for mid-turn guidance, or if that advisor falls under the minimum capability bar. Models of equal capability are allowed together. This save-time check is the advisor pairing validation, and its accepted combinations match the executor-advisor table used by the advisor tool on the Messages API.